A data engineer loads Cowork settings history into a warehouse table and parses each telemetry destination as a URL. The job keeps crashing on rows that are blank, lack `https://`, or hold text in angle brackets.

Those rows are valid values of `new_otlp_endpoint` and `previous_otlp_endpoint` in `org_cowork_otlp_settings_updated`, the Claude Compliance API activity for changes to Cowork's OpenTelemetry export settings. A URL is normally recorded as scheme, host and port only, but the parser must also handle these forms:

- An endpoint entered as only a host and port, without a scheme, is recorded as entered.
- An empty string means the endpoint was cleared.
- `<unparseable-url>` means it was entered in some other form, such as text that is not a URL or a URL whose port is not a number.

Null is a separate case, meaning unset or not modified by that update.